Limits, retries and hedges form the group of Claude API latency levers for a few tasks that run far slower than the rest. The cause must be found first, because it determines the lever. Long work calls for limits and signals. Variance calls for hedged requests, which are second attempts made for tasks that reach a deadline. Stalls call for retry settings, rate-limit headroom and moving compaction off the user's path.